**Q: A colleague told me the tool panel in the computer-use-best-practices quickstart (Anthropic's claude-quickstarts) can check coordinate scaling just by clicking a screenshot. True?**

True. The tool panel is the page for running tools by hand without the model. When you click a screenshot there, it fills the nearest `coordinate` field with the image-pixel position you clicked and displays the corresponding screen-pixel position. The README describes this as the fastest way to sanity-check coordinate scaling. Launch the panel with:

```bash
python -m uvicorn dev_ui.tool_panel.server:app --reload
# open http://127.0.0.1:8000
```

Should a red banner appear, the macOS Screen Recording or Accessibility permission is missing. The first is needed for screenshots and the second for mouse and keyboard control.